**Reading a history log from a tutoring service on Sonnet 5.5**

Sonnet 5.5 has preserved thinking. Each `thinking` block's `signature` records the `system` prompt, the `tools` and the messages that came before it, and the Claude API requires a match when the block is replayed. The lines below come from the service's own log, in a format the team chose.

```
conv A  turn 40  COMPACTION (server-side, threshold)
conv A  turn 43  refused: system prompt re-rendered
conv B  turn 12  refused: thinking removed from turn 6 only
conv C  turn 2   refused: kind=unrelated pattern=foreign_prefix
```

The first line is healthy. Compaction is the only place where a conversation's prefix is supposed to change, so the log gives it its own label, and any other prefix change stands out as a defect. The team uses server-side compaction because it and context editing are the preferred ways to shorten history on these models.

The second line shows what a threshold compaction block does not reset. The check on `messages` begins again at that block, while `system` and `tools` remain under the check. Re-rendering the prompt at turn 43 was still an edit.

The third line is a hole in the middle. Thinking from turns 1 through 5 and from turn 7 onward was sent, and turn 6's was not. The first block past the hole fails, along with all the blocks behind it. Sending blocks out of order has the same result.

The fourth line is no prefix edit at all. Conversation C carried a block produced in some other conversation, which means the session key is wrong. The repair belongs in the keying code.